**Able to call the API, still refused**

Having the ability to send Admin API requests doesn't guarantee that a bucket registration for Enterprise Frontier Safeguards (EFS, beta) succeeds. Anthropic also has to have approved the organization for customer-owned storage; without that approval, registration fails with a message to contact the Anthropic account team. Another refusal covers organizations to which the feature isn't available at all. That one is identified by reading `error.details.error_code` in the response body, where the value is `organization_not_eligible`.